Claude Managed Agents includes web search in the agent toolset and has it on by default, though without `max_uses`, `citations` or `cache_control`. The Messages API works the other way around: the developer adds a `web_search` tool to the request's `tools`, and that entry holds the settings, including `max_uses`, domain lists and `user_location`. A Messages API entry with a search cap and a domain list reads:

```json
{
  "type": "web_search_20250305",
  "name": "web_search",
  "max_uses": 5,
  "allowed_domains": ["example.com", "trusteddomain.org"]
}
```